**The SDK has classes for hooking computer use up to my own desktop. Those are client-side, so the cloud platform shouldn't matter, right? I'm using Claude Fable 5.2 on Bedrock.**

The platform and the model both matter. Anthropic's docs list neither Claude Fable 5.2 nor Claude Mythos 5.2 on Amazon Bedrock for the SDK classes that connect computer use to your own desktop, and the same holds for the classes that connect browser use to your own browser. Finding the classes in the SDK doesn't establish that this combination is supported, so don't rely on them with these two models on Bedrock. Bedrock offers both models on `bedrock-runtime` only, and that endpoint's page lists what it lacks.